A leaked token is one risk of running a whole agent in a single container. Generated code and credentials share the same space there, so prompt injections could persuade the model to read its own environment and expose a secret. According to Anthropic's Applied AI team, one defense is to set up robust guardrails within that container. The team says a much more secure approach is to separate the pieces so that credentials never sit in the code-execution sandbox at all, which is the decoupled design that Claude Managed Agents uses.